How long should a script wait before declaring a certificate rollout failed? A developer at a vending machine operator is automating the last step for the two deployments that connect Claude to restocking data, and needs both a signal and a time limit.

For a Claude Enterprise MCP tunnel with your own server certificate, the signal is in the `mcp-proxy` log:

```text
TLS certificate reloaded
```

That line shows up within 2 minutes of writing the new files. It has to be checked on each install, so a match on one deployment says nothing about the other.

The script also needs one branch. On Helm, if the pods are in `Init`, delete them so that they restart, and skip the log check for them.